**Revision log: scope list for a Claude Enterprise operations snapshot**

This log tracks how the scopes (permissions) for one read-only Enterprise Admin API key changed across drafts.

**Draft 1: usage numbers.** The snapshot began with reports only. `read:analytics` covered everything: engagement, adoption, cost, and usage reports from the Claude Enterprise Analytics API, and token usage and cost reports from the Usage and Cost Analytics API.

**Draft 2: connectors added.** `read:connectors` joined the list to show the organization's connectors, what each custom role allows on them, members' connector requests, and blocks. Its write counterpart is named `write:connector_requests` and approves or denies requests and sets or removes blocks. It was left off because the snapshot takes no action.

**Draft 3: effective settings added.** These come from the Compliance API through `read:compliance_org_data`, which also reads security posture and organization metadata (names, types, roles, and groups). The scope opens every Plugins API `GET` endpoint and every Connectors API `GET` endpoint (beta), so it overlaps with `read:connectors`. The team kept both, since `read:compliance_org_data` works only while the Compliance API is on.

```text
read:analytics
read:connectors
read:compliance_org_data
```

**Beta note attached to the final draft.** The connector data depends on the Connectors API, which is in beta. Possible later additions carry the same label: the Admin API for project tags, the Admin API IP allowlist endpoints, and the Claude Code Managed Settings API. So do two abilities within other scopes, namely reading user preferences under `read:compliance_user_data` and signing members out everywhere under `write:members`.